Lena administers a shared build machine. A colleague's agent script ran there last week, and he asks her whether its conversation is still saved somewhere. She has searched the project folder without luck.

The conversation isn't kept there by default. Claude Code stores sessions, including those created through the Claude Agent SDK, as `.jsonl` files at this path:

```
~/.claude/projects/<encoded-cwd>/*.jsonl
```

A session is the agent's conversation history: the prompt, tool calls, tool results and responses. The `<encoded-cwd>` part is the absolute working directory with each non-alphanumeric character turned into `-`, so `/Users/me/proj` appears as `-Users-me-proj`.

Lena should also check how the script's environment was configured. When the `CLAUDE_CONFIG_DIR` environment variable is set, the sessions are under `$CLAUDE_CONFIG_DIR/projects/` instead. The check is useful to her colleague because resuming a session by ID needs the session file to exist on the current machine.